**Decision guide: IAM permissions for the Amazon Redshift Data API**

The `redshift-api` skill in Anthropic's claude-tag-plugins repository splits the permissions a calling identity needs into two layers. One layer covers API actions, and the other covers obtaining database credentials.

**Layer one: the actions.** The identity needs the `redshift-data:` permissions for what it calls, granted on the cluster or workgroup ARN. The set is `redshift-data:ExecuteStatement`, `:BatchExecuteStatement`, `:DescribeStatement`, `:GetStatementResult`, `:CancelStatement`, `:ListStatements`, `:ListDatabases`, `:ListSchemas`, `:ListTables` and `:DescribeTable`.

**Layer two: the credentials.** Choose according to how you connect.

- If you connect to a provisioned cluster with `DbUser`, grant `redshift:GetClusterCredentials` or `GetClusterCredentialsWithIAM`. The resources are `dbuser:<region>:<account>:<cluster>/<dbuser>` and `dbname:.../<database>`.
- If you connect to a Serverless workgroup, grant `redshift-serverless:GetCredentials` on the workgroup ARN.
- If you supply a Secrets Manager secret through `SecretArn`, grant `secretsmanager:GetSecretValue` on the secret ARN.

**When a call fails.** A `ValidationException` that mentions credentials usually points to the second layer. In that case the `redshift-data:*` permission is typically in place and the credential-retrieval permission is the missing piece, so check the entry above that matches your connection.

**What a shared role can see.** The IAM role also shapes statement history. `ListStatements` has a `RoleLevel` flag whose default, `true`, returns statements from every session that assumes the same IAM role. To see only what the current IAM session ran, send `false`:

```json
{"Status": "ALL", "RoleLevel": false}
```